Dana, a network administrator at a publishing house, gets a ticket: the editorial team added their manuscript server to Claude by its web address, and Claude can't get through. The server sits behind the company firewall.

The server is a remote Model Context Protocol (MCP) server added as a custom connector, and Claude connects to it from Anthropic's infrastructure. Claude has to reach it from the public internet on port 443, so the firewall must let that traffic in. Dana's fix is to look up the outbound ranges on Anthropic's IP addresses page and allow those ranges in the firewall. If the server were on a private network rather than simply firewalled, and the company were on an Enterprise plan, an MCP tunnel would be the thing to evaluate instead.